Typos keep slipping into a study's database, and one clinic has made the same procedural mistake three times. The project lead wants the next protocol to say how such problems are caught and fixed.

The clinical-trial-protocol skill in Anthropic's anthropics/life-sciences GitHub repository addresses this under the quality control (QC) procedures of Section 10.8. The electronic case report form (eCRF) runs automated range, consistency and logic edit checks. The system generates queries for out-of-range or inconsistent data, and the site resolves them with corrections or explanations.

All protocol deviations, meaning departures from the protocol, are documented and tracked. Recurring ones, like the clinic's repeated mistake, call for corrective and preventive actions (CAPA).

To see trends, the team defines quality metrics: query rates, deviation rates, enrollment rates and monitoring findings. These are tracked over time and reviewed at study team meetings.